Installing the Ruby language server through a Gemfile takes two steps with Bundler. First, the gem is declared in the development group:

```ruby
gem 'ruby-lsp', group: :development
```

Second, Bundler is run:

```bash
bundle install
```

These steps appear under "Via Bundler" in the README of the ruby-lsp plugin for Claude Code, as an alternative to the recommended direct gem install.